Visitors to a museum chat with a guide app that reads exhibit pages. The developer wants it to open only the museum's sites, and has also drafted a separate list of places it must never open, intending to send both.

Claude's web fetch tool in the Messages API offers a parameter for each idea, but a definition can hold only one of them. `allowed_domains` means fetch only from these domains. `blocked_domains` means never fetch from these domains, and it cannot be combined with `allowed_domains`.

For a guide limited to known sites, the allow list is enough:

```json
{
  "type": "web_fetch_20250910",
  "name": "web_fetch",
  "allowed_domains": ["example.com", "docs.example.com"]
}
```

An app that only needs to rule out a few places would instead send `"blocked_domains": ["private.example.com"]`. Restricting to known safe domains with `allowed_domains` is also one way to reduce data exfiltration risk.